Claude Code takes on coding tasks that a developer delegates to Claude. It is an agentic coding tool, and it comes with the agent loop, tool execution, and runtime already provided. That places it at a higher level than Anthropic's client SDKs, which are general-purpose Messages API clients. With a client SDK, the developer sends each request to the Claude API and handles each response. With Claude Code, the developer hands over the coding task.